**Briefing: what ncr-writeup hands to root-cause-capa**

In Anthropic's Claude for Manufacturing plugin, the `ncr-writeup` skill produces nonconformance reports (NCRs) and the `root-cause-capa` skill consumes them. Four points govern the handoff.

**The citation is the gate.** For `ncr-writeup`, "it looked wrong" is never enough, because a nonconformance exists only against a specific requirement. An NCR that cites none is not an NCR. When `root-cause-capa` receives one, it blocks and directs the reader back to the requirement-citation reference of `ncr-writeup`.

**Subjectivity must be declared up front.** The `is_subjective` flag marks a finding that rests on observation, with no measurable requirement cited. `root-cause-capa` needs to see the flag before it tries anything, as a computed pattern check cannot be run against a characteristic nobody measured.

**A revision mismatch may be the root cause.** According to `ncr-writeup`, having two revisions of a print in circulation is a genuine root cause and one of the most common in the industry. Its example has the shop copy at Rev A and the library at Rev C. Such a discrepancy is probably the finding, so it belongs in the NCR and is not a nuisance to be settled quietly.

**A blocked NCR is an expected result.** Blocking on a missing requirement does not mean the run failed. The skill is doing what it exists to do, which is refusing to record a nonconformance against nothing. The plant receives a specific question that someone can answer, in place of a document that would not survive an audit.